The output of `gcloud auth application-default print-access-token` serves as the bearer token when someone on Google Cloud (Anthropic managed) removes a telemetry destination, a target that the Claude API sends spans to. The project comes from `$ANTHROPIC_GOOGLE_CLOUD_PROJECT` and the `tdst_...` ID from `$DESTINATION_ID`:

```bash
curl https://claude.googleapis.com/v1/projects/$ANTHROPIC_GOOGLE_CLOUD_PROJECT/locations/global/claudeOrganization/invoke/v1/organizations/telemetry_destinations/$DESTINATION_ID \
    -X DELETE \
    -H 'anthropic-version: 2026-10-21' \
    -H "Authorization: Bearer $(gcloud auth application-default print-access-token)"
```

That command is the Google Cloud version of the beta Delete a Telemetry Destination endpoint, and the destination it removes can't be restored.